A sector analyst has five separate reasons to like a company, and her draft mixes them into one long essay. Her director asks her to break the case into clear, named arguments that a reader can scan.

The Equity Research Initiation Report Template in the initiating-coverage skill, from Anthropic's anthropics/financial-services repository, builds the investment thesis from pillars. A pillar is one argument with its own title, set out under a heading of this shape:

```
**[Thesis Pillar 1]: [Title - e.g., "Large and Growing TAM"]**
```

The template shows three pillars. Their example titles are "Large and Growing TAM" (TAM is total addressable market), "Differentiated Technology/Product" and "Strong Execution and Management". These titles are illustrations, so she writes her own. The template also says to add 2-3 more pillars as needed, which leaves room for all five of her arguments.